Binding the Google service account `inference-worker@my-project.iam.gserviceaccount.com` to an Anthropic service account, so that it can call the Claude API, takes one JSON object in Workload Identity Federation. The object carries the issuer ID (`fdis_...`), the Anthropic service account ID (`svac_...`) and the workspace ID (`wrkspc_...`), along with the audience and claims a Google token must present. That object is the federation rule, here named `gcp-inference-worker`:

```json
{
  "name": "gcp-inference-worker",
  "issuer_id": "fdis_...",
  "match": {
    "audience": "https://api.anthropic.com",
    "claims": {
      "sub": "104892101234567890123",
      "email": "inference-worker@my-project.iam.gserviceaccount.com"
    }
  },
  "target": {
    "type": "service_account",
    "service_account_id": "svac_..."
  },
  "workspace_id": "wrkspc_...",
  "oauth_scope": "workspace:developer",
  "token_lifetime_seconds": 600
}
```